**Consuming a stream: why order matters in the Anthropic Ruby SDK**

The object returned by `client.messages.stream` in the Anthropic Ruby SDK represents a Claude API response that is still arriving. A stream is *consumed* when it has been read to its end, and that state changes what its helpers can deliver.

The text helper shows the effect most clearly. On a stream that has not been consumed, this line prints each piece of text as it comes in:

```ruby
stream.text.each { |text| print(text) }
```

After consumption, `stream.text` yields nothing, so the block never runs and nothing is printed. One way to consume a stream is to call `stream.accumulated_message`, which waits for the end of the stream before returning. A program that wants both live text and the finished message therefore calls `stream.text` first:

```ruby
stream.text.each { |text| print(text) }   # live text
message = stream.accumulated_message      # afterwards
```

Tool input also arrives in pieces, but it is read from events instead of from `stream.text`. The starting point is a new stream created with `tools:`. Iterating over it and filtering for `Anthropic::Streaming::InputJsonEvent` gives the fragments, each available as `partial_json`:

```ruby
stream.each do |event|
  print(event.partial_json) if event.is_a?(Anthropic::Streaming::InputJsonEvent)
end
```

In both cases the incremental reading is done on a stream that has not yet been consumed, and `stream.accumulated_message` follows it.